**Organization default and members' own model choices**

An organization default in Claude Enterprise sets the model that new conversations start on, but it doesn't lock members to that model. They can still switch models within their own conversations. A member's selection then carries over to their next conversation. The carry-over lasts until the organization default is changed, at which point those individual selections are reset. Changing the default thus affects members who had picked a different model as well as those who had not.